**Scheduled tasks for rolling research synthesis**

A scheduled task in Claude Cowork runs work at set times. Create one by asking Claude or by opening Scheduled in the sidebar. This request runs a custom skill, `/interview-findings`, on weekday evenings:

```
Set up a scheduled task for weekdays at 6pm: check Research/Onboarding-Study-Q2 for new transcripts and re-run /interview-findings, updating the findings doc and noting which themes moved.
```

When the task uses a folder on your computer, keep the computer on and awake with the Claude desktop app open so Claude can access that folder.